**Q: I found `examples/run1-webshop/references-card-declines.md` in Anthropic's oncall-kit repo. Are those real payment incidents that Anthropic handled?**

No. That file in the GitHub repository anthropics/oncall-kit is labeled a fictional example artifact. It is a triage reference for card declines at a made-up web shop, and it shows the kind of document that `oncall-setup` Phase 1, called Mine, drafts from a team's past incidents. Its header says it was drafted from 14 incidents between 2026-04 and 2026-06, but those incidents, the IDs such as INC-311, the team handles @payments-core and @risk-eng, and the time estimates are all sample data. Read it as a model of the output's shape, not as a record of real events.